**`Sandbox settings not changed` (Claude Code)**

`Sandbox settings not changed` means that Claude Code failed to save the change you made in the `/sandbox` command. The file involved is `.claude/settings.local.json`, where `/sandbox` saves changes to Bash sandboxing settings. Bash sandboxing runs Claude's shell commands in a sandbox that limits their write locations and reachable hosts. The error message includes a reason, and the fix depends on whether that reason is invalid JSON or something else.